**I'm an admin who requires the Claude Code sandbox on our machines. My understanding is that a repository's project settings can't loosen it. Correct?**

Correct, as of Claude Code 2.1.285. That release changed sandbox settings so that project settings are blocked from four things. They cannot widen or turn off an admin-required sandbox. They cannot replace the proxy behind a managed deny list. They cannot extend a strict allowlist. And they cannot reopen managed read-denies. On version 2.1.285 or later, a project's settings file cannot undo any of these restrictions that come from an admin or managed configuration.